File-by-file review of a large change calls for one kind of agent repeated many times, whereas ordinary delegation draws on a reviewer, a test writer and `{"type": "self"}` (a copy of the lead). Claude Managed Agents (beta) lets a lead agent hold both arrangements. The three entries go in the `subagents` block of its `multiagent_20261001` config, and a narrower list for workflow runs goes in `workflows`. In the Python SDK, where `reviewer.id` is the reviewer agent's ID, the narrower block reads:

```python
"workflows": {"type": "enabled",
              "predefined_agents": [reviewer.id],
              "inline_agents": {"type": "disabled"}}
```